# Where managed keys can be set in Claude Desktop on 3P

Claude Desktop on 3P (third-party) is controlled through managed-configuration keys. Each key has an identifier, a name shown in the app, and a category such as Connection or Capabilities. By default, an administrator has three ways to deliver a key: place it in an MDM profile, write it in the local configuration file, or return it from a bootstrap server. A label in an individual key's entry can override that default. Separately, an "Admin Console" badge on a key means that it also works with Admin Console deployments.

The Azure AI Foundry authentication keys, all in the Connection category, show that the badge is assigned key by key. Three of them describe the Entra ID sign-in and carry the badge: `inferenceFoundryTenantId` (Entra ID tenant ID), `inferenceFoundryClientId` (Entra ID client ID) and `inferenceFoundryAuthFlow` (Entra ID sign-in flow). The fourth, `inferenceFoundryApiKey`, appears in the app as Azure AI Foundry API key and has no badge.

Other Connection keys lack the badge as well. One is `enforceConsoleSignInOrgList`, which the app calls "Enforce Required organization for Claude Console sign-in". Although its name mentions Claude Console, it is not marked for the Admin Console. The two model catalog keys, `modelCatalogEnabled` (Model catalog metadata) and `modelCatalogUrl` (Model catalog URL), are also unbadged.

For any of these four unbadged keys, the delivery routes to plan around are the MDM profile, the local configuration file and the bootstrap server, subject to any label in the key's entry.